After another evening of hunting through records for one test result, a medical resident wonders whether hospital leaders recognize how much of the job is simply finding and understanding information.

Dr. Peter McCaffrey, Chief Digital and AI Officer at the University of Texas Medical Branch (UTMB), said so in Anthropic's case study on Qualified Health and the University of Texas System. "The problem we face is literally one of search, retrieval, and comprehension," he said. "It's 90% of what we do. It's where so much of our workforce gets burned out and it's where most care gaps accumulate." He added that the data and the responsibility to patients keep growing while the workforce is not keeping pace. His view of the consequence: "People both want and deserve a level of access to healthcare that our workforce can't realistically deliver without AI augmentation."